A developer may want a Claude agent to run again and again at set times, with the timing expressed as a cron schedule. Recurring runs of this kind are supported on Anthropic's managed agent harness, Claude Managed Agents, which is in beta. The feature to use for cron-based, repeated agent runs there is named scheduled deployments.